**Q: Is Claude's data residency feature production-ready, and can it be combined with zero data retention?**

Data residency is a stable Claude Platform feature, not a beta, and it is eligible for zero data retention (ZDR). That eligibility has a caveat: restrictions apply to Covered Models, so check whether the model you plan to use is one of them.

The feature consists of two independent settings. Inference geo controls where model inference runs, through the `inference_geo` parameter on Claude 4.6 and later models. Workspace geo controls where data is stored at rest and where endpoint processing occurs. The feature is stable on the Claude API, Claude Platform on AWS and Claude Models on Google Cloud (Anthropic managed), although workspace geo isn't configurable on the last two.